Claude-made Home Screen widgets for iPhone and iPad, in beta on Pro, Max, and Ultra, save entered counts, streaks, and lists on the device, and several account or device events erase them. The data is lost on signing out of Claude or when the session ends, for example because it expires or because Log out of all devices was used. Deleting the Claude app, moving to a new device, and deleting the widget or its artifact also remove it.